**Q: If I tag Claude in our team's Slack channel and ask for a pull request, it goes up under my GitHub name, right?**

No. In a channel where Claude Tag is active, Claude isn't acting on behalf of any single user, and it has its own account in each system it touches. It opens pull requests as the Claude GitHub App, posts in Slack as the Claude app, and queries your data warehouse under a service account that an admin provisioned. Your personal credentials aren't involved. Anthropic says that because no personal user credentials are in play, a shared channel can never become a side door into someone's private documents.